**Can the ADITUS Evo connector remove one specific record, like a single booth or exhibitor?**

Yes. The ADITUS Evo MCP connector, listed in the Claude marketplace for the ADITUS Evo event platform, includes tools that delete an individual record identified by its ID. Among them are:

```
delete_events_by_id
delete_exhibitors_by_id
delete_booths_by_id
delete_articles_by_id
delete_article_groups_by_id
delete_selections_by_id
delete_access_classifications_by_id
delete_access_timeslots_by_id
```

A booth is covered by `delete_booths_by_id` and an exhibitor by `delete_exhibitors_by_id`. The others cover events, articles, article groups, selections, access classifications and access timeslots. The tool list holds further delete-by-ID entries as well, for example `delete_articles_by_id_2`, `delete_booths_by_id_users` and `delete_article_access_classifications_by_id`.